**Traditional and AI-native compared: deploying and maintaining software**

Louis Claxton's AI-native SDLC playbook, published by Anthropic on August 21, 2026, sets traditional practice against an AI-native version for the last two stages of the software development lifecycle.

| | Traditional | AI-native |
|---|---|---|
| CI/CD (Stage 5: Deploy) | Pipelines run deterministic scripts. Flaky-test triage, the changelog and the cause of a broken build wait for a human. | Claude Code runs non-interactively in the pipeline, in a sandbox. Deployment is exposed through MCP, and rollback is rehearsed before the agent needs it. |
| Maintenance (Stage 6) | Work is reactive. A 3 a.m. alert can be missed, and a ticket can sit in the backlog. | A trigger invokes Claude with no person in the path. People triage and review the work but no longer have to start it. |

On the deploy side, the playbook's first move is read-only. The platform engineer calls `claude -p` from a pipeline job to draft the changelog, summarize a flaky test or triage a failed build, as in this step:

```yaml
- name: Triage failed build
  if: failure()
  run: >
    claude -p "Read the build log at out/build.log. Identify the most
    likely cause, say whether the failure looks flaky or real, and write a
    three-line summary for the PR thread." >> triage.md
```

Maintenance goes further by removing the person who launches the work. The trigger can be a ticket, a channel message, a schedule or a control-band breach, which is a monitored metric moving outside the bands set around its baseline. Claude diagnoses, acts only through gated routes, and records its findings as intent.md, a document in the Stage 1: Plan format that re-enters the pipeline.

Stage 6 runs headless, so the playbook puts an independent confidence gate between stages. That gate is a deterministic check or an adversarial reviewing agent, and it decides whether the previous stage's output continues or is escalated to a human.